Some teams want every similarly named Slack channel to give Claude the same access without adding each channel by hand. An Owner can do this by applying a bundle of access to a name pattern, scoped to one workspace or to all of Slack. Channels that come to match afterward, whether newly created or renamed, are covered too. Claude Tag calls this arrangement a channel rule, one of the four places where a channel session's access can come from.